# Choosing how a streaming interface shows Claude Sonnet 5.6's thinking

An application that streams Claude API responses from Claude Sonnet 5.6 has to decide what the user sees while the model reasons. The `display` setting for thinking offers summaries or titles, and they behave differently.

**Pick summaries when you want an account of the reasoning and can wait for it.** With `display: "summarized"`, Claude Sonnet 5.6 delivers each summary once the reasoning has finished. The remainder of the response streams as usual. Claude Sonnet 5.5 streams its summaries while the reasoning is under way, so a client built for that model may be using the summary text as its sign of activity. On Claude Sonnet 5.6, such a client needs another way to show progress, and it must not time out during the wait.

**Pick titles when the goal is visible progress.** With `display: "titles"`, Claude Sonnet 5.6 can stream thinking titles, which are short labels saying what the model is working on. Titles replace the thinking summary, so you get one or the other. The feature is in beta on Claude 4 and later models.

| Setting | What Claude Sonnet 5.6 sends | Timing |
|---|---|---|
| `display: "summarized"` | A summary of the reasoning | After the reasoning ends |
| `display: "titles"` (beta) | Short titles in place of the summary | Streamed, for showing progress |

**Test at the effort level you intend to ship.** Effort influences how much thinking the model does. Without an explicit setting, Claude Sonnet 5.6 runs at `medium`, one change from Claude Sonnet 5.5's default of `high`. A team that wants `high` has to set it. Because a given level means a different amount of thinking on each model, try several levels on your own workload before settling on one.